**What's the quickest way to confirm that my MCP App's `preferredDisplayMode` setting works in Claude?**

Start a new conversation and ask Claude to open your app. If your server sets `preferredDisplayMode` to `fullscreen` in `_meta.ui` of the view's `ui://` resource, you should see two results: the view (the rendered instance of your app's UI) opens in the side panel next to the conversation without a click, and its `displayMode` is `fullscreen`.

That value is correct for the side panel, since Claude reports `fullscreen` both there and in full screen. Claude tries the move once, after the view has started and the tool call has returned without an error. Check that your organization has the side panel, because it isn't available in every organization or conversation.